A code reviewer approving edits to agent network rules asks whether any route can slip access past the agreed maximum. Openshell-policy, in anthropics/claude-quickstarts, calls that maximum the ceiling and proves each kind of policy change against it.

- `grow`, deciding a proposal, proves the gateway's candidate effective policy against base plus ceiling. A proposal that exceeds it is rejected, and an unproven one is left for a person.
- Promote proves each new grant alone with base and the current grants, skipping one that fails, then all new grants together. On failure nothing is written.
- Shrink proves base plus new grants against base plus old grants, then against base plus ceiling. On failure nothing is written.
- `make check` or CI proves base plus current grants against base plus ceiling and exits non-zero on failure.